A release manager shipped a new version this morning, and support has since heard complaints. He has to work out whether the release is to blame and then tell leadership how users were affected. With the New Relic connector for Claude, he can do both from a conversation. The connector lets Claude analyze errors, logs, transactions, golden metrics and deployment impact in New Relic, so he can ask about the deployment's effect and then look at errors and logs. It also lets Claude generate two kinds of report: alert insight reports and user impact reports. The user impact report suits his update to leadership. One condition applies: the connector's AI analysis tools need the Advanced Compute add-on.